Three volunteers share a PHP script that turns a community garden's meeting notes into action lists with Claude. Each keeps a private config file holding a key, and the script contains code to find that file, read it and hand the value along.

With the Anthropic PHP SDK (`anthropic-ai/sdk`), that lookup code can go, because the client finds its own credential when it is created with no arguments:

```php
use Anthropic\Client;

$client = new Client();
```

`new Client()` reads the `ANTHROPIC_API_KEY` environment variable, or another configured credential such as a profile created with `ant auth login`. One volunteer can set the environment variable while another relies on an `ant auth login` profile, and the same two lines of PHP work for both of them.